`client.Beta.Organization.Analytics.Summaries.List` is the beta method in the Anthropic Go SDK (anthropic-sdk-go) for an organization's analytics summaries. Given a context and an `anthropic.BetaOrganizationAnalyticsSummaryListParams` query, it calls GET /v1/organizations/analytics/summaries. What comes back is a `*pagination.PageCursor` whose items have the type `anthropic.BetaAnalyticsSingleDayActivitySummary`, along with an error.

```go
client.Beta.Organization.Analytics.Summaries.List(ctx context.Context, query anthropic.BetaOrganizationAnalyticsSummaryListParams) (*pagination.PageCursor[anthropic.BetaAnalyticsSingleDayActivitySummary], error)
```